**I'm new to building for Claude. While testing my server I can see my MCP App's entry point, which is great. We're planning a Community listing. Will the people who install it see the same thing?**

They won't. An MCP App's entry point that appears while you test your MCP server as a custom connector in Claude, added by its URL, stays hidden for people who install a Community listing of that connector from the Connectors directory. This is one of the places where custom-connector testing and the published connector differ. Seeing the entry point during your own tests therefore doesn't mean that users of a Community listing will have it.